Choosing between stateless `query()` and the stateful `ClaudeSDKClient` is a decision that comes up when moving an agent to the Claude Agent SDK. So is connecting the SDK's OpenTelemetry export to an observability stack that a team already runs. Both topics are covered in the Claude Cookbooks notebook `04_migrating_from_openai_agents_sdk.ipynb`, which is recipe 04, "Migrating from the OpenAI Agents SDK."